**Briefing: Reported Results of tl;dv's Claude Integration**

*Subject.* tl;dv, a meeting intelligence platform, appears in a Claude customer case study that lists its industry as software, its size as small, its location as Europe and its product as the Claude Platform.

*Business figures.* The case study credits the Claude integration with three business outcomes, which it presents as reflecting the greater value users drew from the platform:

| Measure | Reported change |
|---|---|
| New customer sign-ups | 300% growth |
| Revenue | 500% increase |
| Monthly customer churn (customers who leave) | 20-30% decrease |

*Product speed.* After Claude was integrated, users saw a 50% increase in the speed of meeting summary generation, according to the case study, so key meeting insights reached them sooner. It calls this a rapid "time to aha moment" and reports that it significantly boosted customer satisfaction.

*Engineering view.* Yalin Gunayer, AI Engineer at tl;dv, tied the company's preference to uninterrupted service: "Anthropic is the undisputed winner for us because Claude allows us to serve our users without any interruptions or delays. We see consistently fast response times, high uptime, and excellent documentation and SDKs." Uptime is the share of time a service is available, and SDKs are software development kits.

*Attribution.* The percentages are the case study's reported results for tl;dv, and the assessment of reliability and developer materials is Gunayer's own.